Noor works alone on a scheduling app and has nobody to look over her changes before release. She has been pasting chunks of code into the conversation and asking whether anything looks wrong.

Claude Code's `/code-review` command fits better, because it checks the current diff for correctness bugs. `/review` is an alias for it. With `--fix`, the command can also apply its findings. When a contributor opens a pull request, Noor passes the PR number to review that pull request instead of her current diff. For a multi-agent review that runs in the cloud, she uses `ultra`.

```
/code-review
/code-review --fix
/code-review high 1234
/code-review ultra
```

Each line is a separate message, and `1234` stands for the pull request number.